**Handling uncertainty when drafting an OpenShell rule**

An agent that is unsure how much access a task needs should write that doubt into `intent_summary`, the proposal's statement of purpose, and leave the rule narrow. One denied REST request does not justify `access: full`, and hosts like `*.com` or `**` are wildcards to avoid. Tokens, credentials, secret values and query strings stay out of rule paths. These instructions are among the norms in `policy_advisor.md`, the policy advisor guide from NVIDIA OpenShell v0.1.2.